What a Claude Code cloud session can reach on the network, which environment variables it has, and which setup scripts it runs are all determined by one saved configuration. That configuration is the cloud environment, and no cloud session runs without one. New users don't always have to create their first by hand: when none exists, onboarding can set up the **Default** environment, whose network access level is **Limited**.